**Checklist for running an MCP working group or interest group meeting**

Leads of Model Context Protocol (MCP) groups, called Facilitators in interest groups, choose how often their group meets, in what format and for how long. No fixed cadence is imposed, but each meeting has requirements.

*At least 7 days ahead*
- Publish the meeting on meet.modelcontextprotocol.io.
- Confirm that it is open to all community participants. Closed meetings and organization-internal meetings are not allowed.

*Before the meeting*
- Prepare a public agenda and link Project Policies from it.
- Post the agenda, or a link to it, as a GitHub Discussion in the Meeting Notes category, which is where it should appear.
- Bring WG Members and Participants into agenda preparation, note-taking and facilitation.

*During the meeting*
- Run it under the Code of Conduct and the Antitrust Policy. The Conduct of Meetings section of the Antitrust Policy requires agendas and minutes.
- Keep the official Google Meet transcription as the only automated record. The Code of Conduct does not permit third-party AI notetakers or meeting bots.

*Within 48 hours afterward*
- Publish the notes to the same discussion that holds the agenda.

*Between meetings*
- Use the group's Discord channel for quick questions and coordination, bearing in mind that replies there are best effort.
- Move long-form technical discussion to GitHub Discussions in the modelcontextprotocol/modelcontextprotocol repository, which are triaged weekly. A group may have its own Discussions category on request, and Leads are granted the roles needed to manage and moderate both the channel and the Discussions.